Claude Console analytics do not migrate to Claude Enterprise. When a team moves Claude Code over, the Enterprise organization begins with a fresh reporting history, so any Console data needed for historical dashboards should be exported before cutover. Console keys don't carry over either: calling the Enterprise organization's Analytics/Admin API takes a new API key created in that organization. Traffic left on Console API keys, CI for example, continues to show up only in Console reporting.